**Taking over a connector that a plugin ships**

Tomasz administers Claude Desktop on 3P (third-party) at an engineering consultancy. A popular plugin includes a connector to the firm's drawing archive, but he wants to control how that connector is set up, and he has been planning to keep an edited copy of the plugin.

A managed MCP server avoids the copy. When an entry in the administrator setting `managedMcpServers` has the same `url` or the same name as a plugin's remote MCP server, Claude Desktop uses the administrator's entry in place of the plugin server.

Tomasz gives the entry:

* a `transport`
* the plugin server's `url`
* either `oauth`, so each user signs in, or `headersHelper`, for a server that takes its token from a script

The plugin's servers are declared in its `.mcp.json` file, which is where he finds the name and address to match.